Priya runs the back end for a small bookshop's website. Her editor finishes her lines of code and a chat tool answers her questions about libraries, yet she still makes every change by hand across many files. She wonders whether newer tools are really a different kind of thing.

Anthropic's article "What are the key benefits of transitioning to agentic coding for software development?" draws the line she is looking for. AI-assisted tools complete syntax and answer documentation questions. Agentic systems such as Claude Code execute entire development tasks autonomously: they navigate the codebase, understand its dependencies, modify multiple files and verify that their changes work correctly. The article puts the contrast briefly: autocomplete reduces keystrokes and chat assistants explain concepts, but agentic systems actually implement features.